Claude Ship is the Anthropic product that includes Code Review. As described in "The path to an AI-native SDLC" (December 17, 2026), Claude Ship needs GitHub repositories and a Claude Team or Enterprise plan. It isn't available with Zero Data Retention, with the HIPAA configuration, or with customer-managed encryption keys. The article raises these conditions as an example of why a team should review how different features work with its stack.